**Q: I figured our Legacy ZDR workspace could call any Claude model we like. Is that still a safe assumption for models that require data retention?**

It isn't. A workspace on Legacy ZDR (Zero Data Retention) can use a model that requires data retention only when Anthropic has authorized your organization to use that model under Legacy ZDR. Without the authorization, the requests fail.

You have two other places to send them:

- A workspace that uses Enterprise Frontier Safeguards (EFS, in beta), where Sealed Safety Data goes to storage that you own.
- A workspace on Anthropic-managed storage, where Anthropic stores encrypted copies of your prompts and responses.